Scheduled tasks in Claude Cowork are created by asking Claude to set one up or by opening Scheduled in the sidebar. One example runs on weekdays at 9am: it checks a Regulatory/Watch folder for new files, runs a custom /applicability-brief skill on each, and writes the brief and action table to a subfolder named for the regulation. Claude needs access to the parent Regulatory folder. When a scheduled task uses a folder on the computer, that computer must stay on and awake with the Claude desktop app open.